A travel coordinator has Claude sign in to an airline site, and the sign-in attempt is rejected. She pictures her password still sitting in the form when Claude resumes working with the page.

1Password for Claude handles this situation. It is the integration that lets Claude use logins stored in 1Password, with 1Password filling them directly on the page. If a submission fails, 1Password clears the filled values before it returns control. There is also a check that follows every fill: after filling a login, 1Password verifies that no credentials were exposed on the page.

These safeguards reduce credential exposure, though browser-based AI still carries risk. 1Password for Claude is in beta for paid plans (Pro, Max, Ultra, Team, Enterprise) using Claude Desktop on macOS, and it requires Claude in Chrome.